A consultant types a long message to Claude about an upcoming client workshop, including her agenda and notes, and ends by asking for lunch spots near the venue. A map appears. She has since started stripping her messages down to a bare address, assuming that everything she writes travels to the map provider.

That workaround rests on a wrong assumption. Maps and weather content in Claude is powered by Google Maps, but users' prompts aren't sent to Google. Claude transforms the query into a generic search request, and that request is what goes out. Google does receive two other things in order to return relevant results: the user's IP address and, if the user has consented, location data. All of it falls under Google's privacy policy. Maps are on by default on Team plans and off by default on Enterprise plans.